A consultancy serves one client on Microsoft Foundry and another on Claude Platform on AWS. Its infrastructure lead must put a relay server in front of each for Claude Code, and he has budgeted time to build two new request formats.

Neither needs a format of its own. Microsoft Foundry and Claude Platform on AWS both implement the Anthropic Messages format, so an LLM gateway fronting either one implements that format: `/v1/messages`, the optional `/v1/messages/count_tokens`, and the `anthropic-beta` and `anthropic-version` headers forwarded unchanged. What differs is the client variable. Claude Code routes to Foundry through `ANTHROPIC_FOUNDRY_BASE_URL` and to Claude Platform on AWS through `ANTHROPIC_AWS_BASE_URL`.

The AWS client needs one addition. A gateway fronting Claude Platform on AWS must also forward the `anthropic-workspace-id` header, because that platform requires it on every request.